**Q: Our Claude Cowork value numbers look weak. Does that mean we picked the wrong use cases?**

Check adoption and engagement before drawing that conclusion. Success metrics for a Claude Cowork rollout fall into three columns, read left to right: are people using it, how deeply, and is it paying off. When any column underperforms, look left first, because low value almost always traces back to an adoption or engagement problem upstream.

Start with usage measures such as activation rate (logged in divided by licensed), weekly actives by cohort, week-2 return rate, and days from training to first real task. Then examine depth: sessions per active user, uptake of connectors, skills and plugins, champion-to-user touchpoints, and help-session participation. A weak value column usually has its cause in one of those two earlier columns.